**`limit` on List RBAC Groups**

`limit` is an optional numeric query parameter of the Claude API's List RBAC Groups endpoint, `GET /v1/organizations/rbac_groups`, which is available to Claude Enterprise organizations only. It sets the number of items returned per page. When `limit` is omitted, the default is `20`. The minimum is `1` and the maximum is `1000`. This request asks for 100 groups per page:

```bash
curl "https://api.anthropic.com/v1/organizations/rbac_groups?limit=100" \
    -H 'anthropic-version: 2026-10-21' \
    -H "Authorization: Bearer $ANTHROPIC_API_KEY"
```